# Two Bids Compared: Conforming and Off-Format

The worked example in the supplier-bid contract of Anthropic's claude-for-manufacturing plugin sets two invented suppliers side by side for a black oxide sourcing event triggered by a quote. All names and figures are sample data, written in YAML. A conforming bid follows the mandated response format, and an off-format bid falls short of it.

| Field | Example Finishing | Example Metalworks |
|---|---|---|
| `conformance` | `conforming` | `off_format` |
| `unit_price` at 50 | 3.10 | `null` |
| `unit_price` at 200 | 2.20 | `null` |
| `as_quoted` at 200 | "200 pcs: $2.20 ea" | "$410 for 200" |
| `fields_missing` | empty | populated |
| `restatement_requested` | `false` | `true` |

Example Metalworks quoted lot prices, so its record holds `unit_price: null` at both quantity breaks and preserves the supplier's wording in `as_quoted`, including "$240 per lot of up to 100 pcs" for the 50-piece break. The contract declines to turn $410 for 200 into a per-piece figure on the record, because that division is the buyer-side normalisation that the mandated format exists to avoid. The bid comparison is allowed to display the result under the label *derived from a lot price, not quoted*, but it never ranks on that number.

The example ends with a selection record, the entry that notes the buyer's decision, awarding the conforming Example Finishing bid with `po_raised: false`. Neither supplier hears anything as a result. The contract states that a selection record is no purchase order and no award notice, so nothing reaches the ERP and nothing goes to a supplier. Should the buyer want an award notice for Example Finishing or a regret note for Example Metalworks, each is prepared as a draft, the same as any other supplier email.